Adopting, filing or marketing a proposed trademark has to wait for attorney review once a triage search has turned up similar marks. Because a first pass can miss things, a full professional search is often what follows, to catch everything the triage did not find. These are the next steps that the clearance skill of Anthropic's ip-legal plugin, published in the claude-for-legal GitHub repository, gives when similar marks appear in the databases searched.